One demo run of a pottery studio's glaze-recipe agent should be served from the US, though the agent normally has no fixed region. The developer's idea is to start the run as usual and adjust the region after the first message.

Claude Managed Agents gives two places to control `inference_geo`, the pin on which geography serves model requests, and neither is mid-session. It can be set on the agent, or in a `model` override at session create, which sets or clears the pin for that single session. For the demo, the override's `model` is:

```json
{"id": "claude-opus-5-6", "inference_geo": "us"}
```

Leaving `inference_geo` out of an override clears an agent's pin instead. Once the session exists, its pin is fixed for its lifetime. The override replaces the whole `model` object, so any `effort` must be repeated, and `"us"` must be in the workspace's `allowed_inference_geos`.